A grant-writing tool uses several Claude models, and its maintainer has logged a bug titled "Haiku 5.5 overcounts." The evidence: a funding brief measures far more tokens on Claude Haiku 5.5 than it did on Claude Haiku 4.5.

This isn't a quirk of one model. The higher count comes from the newer tokenizer, which converts text into tokens, and every model using it behaves this way. That group is Claude 4.7 and later models along with Claude Haiku 5.5. Given the same input, they produce about 30 percent more tokens than Claude Haiku 4.5, and the precise amount shifts with the text.

The ticket can be closed as expected behavior. What remains is to treat the tool's Claude Haiku 4.5 measurements as outdated for any of those models and to recount the prompts sent to them.